**Reconnect and re-enable in `/mcp` before Claude Code v2.1.257**

**Reconnect** and re-enable are actions in Claude Code's `/mcp` menu that connect an MCP server again. In versions before v2.1.257, either action could connect a server even though a policy update arriving in the middle of the session had blocked it. Claude Code now refuses to connect a server that a restricting setting blocks, and shows `MCP server <name> is blocked by enterprise managed policy`.